**Laptop policies stop at the laptop**

Hannah, an IT administrator at a publishing house, pushed Claude Code settings to every staff laptop through the company's device management (MDM) system. A developer then launched a cloud session from one of those laptops with `claude --cloud`, and the settings weren't in force.

A Claude Code cloud session runs in a cloud environment, away from the device. Settings deployed to a device through MDM or managed settings files don't reach that environment.

Hannah has two routes. Her organization's server-managed settings are fetched from Anthropic's servers when a cloud session starts, except in Claude Tag sessions and on a self-hosted runner that uses Amazon Bedrock or Google Cloud's Agent Platform. If the company routes sessions to a self-hosted environment, running on its own runners, those sessions also read the managed settings file in the runner image.